**What is a ProcessError in the Python Agent SDK, and how do I get the exit code without parsing the string?**

The Python Claude Agent SDK raises `ProcessError` when the Claude Code process ends with a nonzero exit code. The message repeats the code twice:

```
Command failed with exit code 1 (exit code: 1)
```

No string parsing is needed, because the exception's `exit_code` attribute holds the number:

```python
try:
    ...  # code that uses the Agent SDK
except ProcessError as e:
    print(e.exit_code)
```

A bare `ProcessError` means the CLI exited without reporting an error result. From `claude-agent-sdk` 0.2.140 on, when the CLI does report one you get `ResultError`, a subclass of `ProcessError`, so the clause above catches that case too.